The page loads, but the expected switch is missing. A volunteer developer for a food-bank scheduling app, which calls the Claude API through a Claude Console organization, wanted to begin recording organization activity.

The switch is the **Compliance API** toggle on the **Compliance** page in the Claude Console, and it enables the Compliance API. When that page lacks the **Compliance API** section, or shows a page-not-found error, two checks come first:

1. The signed-in user has the admin role.
2. The organization has no parent organization, the top-level organization of a Claude Enterprise tenant.

A volunteer without the role passes the task to an organization admin. If both checks pass and the problem remains, the organization might not be eligible for self-service enablement, and the next step is to contact the account team or Anthropic support at `support.claude.com`.